**Getting the latest Claude for Office admin tooling**

Pulling the newest version of Anthropic's admin tooling for the Claude Office add-in takes one command followed by a session restart, which is what applies the change. An admin who does not need to regenerate the add-in manifest with new options can stop there. One who does need a regenerated manifest re-runs `/claude-for-msft-365-install:setup`. The command that updates the plugin, `claude-for-msft-365-install`, is:

```bash
claude plugin update claude-for-msft-365-install@claude-for-financial-services
```